Before any natural language question can be converted to SQL in the Claude Cookbook's Text to SQL notebook, dated September 23, 2024, five Python dependencies have to be present. A kernel restart may be required afterwards for the notebook to use the updated packages. The dependencies are `anthropic`, `pandas`, `voyageai`, `matplotlib` and `seaborn`, and a single notebook command brings in all of them:

```
%pip install -q anthropic pandas voyageai matplotlib seaborn
```